# Decision Guide: What to Ask Claude's File Creation For

Claude's file creation feature makes and edits spreadsheets, documents, presentations and PDFs directly. The table matches common needs to the output worth requesting.

| Your need | What to ask Claude for | What you get |
|---|---|---|
| Project future finances | An Excel financial forecast | A model with working formulas |
| Track spending against a plan | An Excel budget tracker | Automatic calculations |
| Understand sales numbers | An Excel sales analysis | An analysis of your sales data |
| Complete a PDF form | A filled PDF | The form completed with your information |
| Get feedback on a draft | A redline | Suggestions and comments left on the document |
| Write up a proof or technical documentation | A LaTeX file | Properly formatted text and equations |

## Points that affect the choice

**Name the format when you need a file.** A request for a deck or a document that mentions no file format may be fulfilled as an artifact instead. An artifact is something you edit inside Claude and export once it is finished. That route suits you if you want to keep working in Claude, but a request such as "make this a Word document" states plainly that a file is wanted.

**Give context for forms.** PDF form filling depends on what you tell Claude. Supply your details and explain how the questions should be answered.

**Choose a redline when you want the final say.** Because a redline arrives as suggestions and comments, you can treat Claude as you would a coworker reviewing your draft, taking the feedback you want and passing over the rest.